# Glossary: the words that decide where a value goes in the Anthropic Terraform provider

The Anthropic Terraform provider, which is in beta, manages Claude Platform objects from Terraform configuration. Six terms explain where a configured value ends up.

**State.** The record that Terraform keeps of what it manages. Everything you configure is written there in plain text, with write-only arguments as the exception.

**Plan output.** The preview of changes that `terraform plan` prints. It displays the same values that state holds, so a plan copied into a pull-request comment or captured in a CI log carries those values with it, unless they are sensitive or write-only.

**Sensitive.** A marking that removes a value from plan output and does nothing more. The value still goes into state.

**Write-only argument.** An argument whose value Terraform passes to the API without recording it in state or in a plan. On `anthropic_beta_vault_credential`, the secret arguments work this way; `token_wo` and `secret_value_wo` are two of them.

**Ephemeral variable.** The recommended source for a write-only argument. Give the variable `ephemeral = true`:

```hcl
variable "docs_server_token" {
  type      = string
  ephemeral = true
}
```

**`_wo_version` argument.** The companion that every write-only argument has, such as `token_wo_version` for `token_wo`. Terraform has no means of noticing that a write-only value is different, and the API never hands secrets back. After you rotate a secret, supply the new value and change the companion argument as well; that change is what makes Terraform send it.